The `sts:GetWebIdentityToken` action is the IAM permission that lets an AWS workload request the STS identity token used in Workload Identity Federation (WIF) for the Claude API. A policy allowing it is attached to the IAM role that the Lambda function, EC2 instance, or ECS task runs as. The policy sets `Resource` to `*`:

```json
{
  "Version": "2012-10-17",
  "Statement": [
    {
      "Effect": "Allow",
      "Action": ["sts:GetWebIdentityToken"],
      "Resource": "*"
    }
  ]
}
```